Safety concerns, complex disputes and situations that call for empathy go to people rather than to AI in Lyft's customer support. To help the human agent who takes over grasp the problem more quickly, the handoff comes with an AI-generated summary of the conversation. This routing is part of the support system that Lyft built on Claude for its riders and drivers.